`session_id` and `error` are the two fields that reveal how a deployment run ended in Claude Managed Agents (beta header `managed-agents-2026-04-01`). A deployment run records one trigger attempt of a deployment. On success, `session_id` holds the created session, which is followed through the event stream or webhooks like any other session. On failure, `session_id` is `null` and `error.type` explains why session creation was rejected. This Python SDK loop prints whichever applies:

```python
for run in client.beta.deployment_runs.list(deployment_id=deployment.id):
    print(run.created_at, run.session_id or run.error.type)
```